A network administrator at a publisher sees Claude Code session traffic arriving at an internal server, although the requests name a different host. He wonders whether this routing was set up on purpose.

That pattern matches a Claude Code agent proxy destination: a server to which a rule can send a session's allowed outbound requests in place of the host each request names. The Compliance API feed records `ccr_agent_proxy_destination_created` and `ccr_agent_proxy_destination_deleted`, so he can check whether a destination was added:

```
GET /v1/compliance/activities?activity_types[]=ccr_agent_proxy_destination_created
```

If he also wants to know whether Claude Code agents were added or removed, `ccr_agent_created` and `ccr_agent_deleted` record the creation and deletion of an agent and go in the same `activity_types[]` array.